The early weeks of a toy maker's holiday-line project are missing from its history page. The developer builds that page by listing all Claude Enterprise cloud sessions and keeping rows whose project ID matches.

That approach has a gap for projects in the new projects experience. Without a project filter, the Compliance API remote session list (`GET /v1/compliance/apps/sessions/remote`) leaves out sessions that started before the Compliance API covered these projects for the organization. Passing the project's ID in `project_ids[]` is the way to list those. The request must cover exactly one organization, so a key that reads several also sends the project's `organization_uuid` as the only `organization_ids[]` value.

One gap can remain. Sessions that started before November 13, 2026 can be left out whether or not the filter is used, so the history page shouldn't claim to be complete for earlier dates.